**Q: I'm building a texting bot with the Claude API. My code only delivers what goes through my `send_text_to_user` tool, so an ordinary reply from Claude would never reach anyone. What setting should I use?**

That design is a good match for `tool_choice={"type": "any"}`. It requires Claude to call one of your tools and leaves the pick to Claude, so it fits an application that should never produce a non-tool response. An SMS bot either sends a text or calls another tool, such as a customer lookup.

The setting depends on the model. Claude Haiku 5.5 accepts it, while Claude Opus 5.5, Claude Sonnet 5.5, and Claude Fable 5.1 return a 400. On those three, use `tool_choice: {"type": "auto"}` with an explicit instruction naming the tool, add `"strict": true` to the tool definition, or use structured outputs (`output_config.format`).